# Timeline: A SEV2 Incident with Connected Tools

This sequence traces a hypothetical incident from alert to resolution under the incident-response skill of Anthropic's Engineering plugin. It assumes that the team has connected all three kinds of tool that the skill names by placeholder: `~~monitoring`, `~~incident management` and `~~chat`. Each connector action depends on that tool being connected.

**The alert arrives.** Because `~~monitoring` is connected, the skill pulls alert details and metrics and shows graphs of the affected metrics.

**Severity is set.** A major feature is degraded and many users are affected, which matches SEV2 and a response time of within 15 minutes. A service that was down for all users would have been SEV1, with an immediate, all-hands response. A minor feature issue affecting some users would have been SEV3, with a response within 1 hour, and a cosmetic or low-impact issue would have been SEV4, with a response by the next business day.

**Responders are paged.** Through `~~incident management`, the skill creates or updates the incident in PagerDuty/Opsgenie and pages on-call responders.

**Phase 2, Communicate, begins.** An internal status update is drafted, and customer communication is drafted if needed. A war room and a cadence are set up. The `~~chat` connector lets the skill create a war room channel and post status updates to the incident channel.

**Phase 3, Mitigate, follows.** The mitigation steps taken are documented, and a timeline of events is tracked.

**Resolution is confirmed.** Confirming resolution is the last item listed for Phase 3, and the workflow then moves to Phase 4, Postmortem.